**Where does `cache_control` go in a Python compaction call?**

*Q: Python SDK, Claude Opus 5.6, threshold compaction. I want the system prompt cached apart from the chat. Which argument takes the breakpoint?*

The `system` argument, passed as a list of text blocks with the breakpoint at its end. Threshold compaction is in beta, so call `client.beta.messages.create` with the `compact-2026-01-12` beta:

```python
client = anthropic.Anthropic()
messages = [{"role": "user", "content": "Help me build a website"}]
response = client.beta.messages.create(
    betas=["compact-2026-01-12"],
    model="claude-opus-5-6",
    max_tokens=16000,
    system=[
        {
            "type": "text",
            "text": "You are a helpful coding assistant...",
            "cache_control": {"type": "ephemeral"},
        }
    ],
    messages=messages,
    context_management={"edits": [{"type": "compact_20260112"}]},
)
```

When compaction occurs, the system prompt's cache stays valid and is read from, while only the summary needs a new cache entry.